Every quarter, a customer success lead at a software vendor reuses a folder of hand-written prompts: one for preparing renewals, one for quarterly business review slides, one for follow-up notes after meetings. Keeping them current for the whole team has become a chore.

Salesforce in Claude covers these jobs with ready-made skills. The plugin, which brings an organization's Salesforce data and workflows into Claude, bundles 37 sales skills built by Salesforce. They handle workflows such as renewal prep, QBR (quarterly business review) decks, pipeline coverage, and meeting follow-up. To get them, the vendor's Salesforce admin requests access through AgentExchange and a Claude Primary Owner or Owner enables the plugin. It is in beta on all paid Claude plans for organizations Salesforce approves, and it currently runs in chat and Claude Cowork (web and desktop).